**Reporting pipelines with Claude Skills**

A Skill gives Claude the ability to produce a particular kind of file, such as an Excel workbook or a slide deck. A pipeline chains several Skills so that one workflow turns out a set of related documents. The Claude Cookbook notebook "Claude Skills for financial applications", published October 15, 2025, builds such a pipeline in Python (Anthropic SDK 2.0.0 or later, with the model set to `claude-sonnet-5-5`) out of three Anthropic Skills that run in a fixed order:

1. **Excel (`xlsx`)** analyzes the data, with calculations and charts.
2. **PowerPoint (`pptx`)** summarizes the insights in a presentation.
3. **PDF (`pdf`)** documents the process in a formal report.

The notebook treats this chaining as essential for production systems in which one data source has to yield several related documents. A quarterly close is a typical case: analysts want a workbook, executives want slides, and the record needs a written report. Producing that suite has traditionally meant using multiple tools and coordinating between them by hand.

Four benefits are credited to the pipeline approach. Data stays consistent across all the documents. Total generation time goes down. Token usage, meaning the input and output tokens that the API calls consume, is optimized. The pattern also scales to multiple report types.

For the full run, from Excel analysis through PowerPoint summary to PDF documentation, the notebook gives an expected total of 2-3 minutes. That figure covers all three documents together and describes this example, which has a two-sheet workbook, a three-slide deck and a short report.